**Q: Before I add the AWS MCP plugin to Claude, I'd like to see what the agent will actually be able to call. How many tools are there, and what are their exact names?**

The AWS MCP Server, a managed server listed as "AWS MCP" in the Claude marketplace, provides nine tools:

- `aws___call_aws`
- `aws___get_presigned_url`
- `aws___get_regional_availability`
- `aws___get_tasks`
- `aws___list_regions`
- `aws___read_documentation`
- `aws___retrieve_skill`
- `aws___run_script`
- `aws___search_documentation`

Every name begins with `aws` followed by three underscores. Access depends on what the agent is doing. Searching AWS documentation and retrieving service information need no authentication, while executing AWS API calls, running Python scripts in the sandboxed environment and following curated skills require your existing IAM credentials.